Seeing usage rise in your own Console can look like proof that you paid. The founder of a patent-abstract search tool reached that conclusion after charging a request to a law office and later finding it counted on his side.

The count is correct, and he didn't pay. With Linked billing, the beta Claude Platform OAuth feature for billing Claude API requests to a customer's organization, the app company's User profiles page (https://platform.claude.com/customers/user-profiles) treats a customer-paid request in a particular way. **Requests** and **Tokens** count it. **Your spend** doesn't. Usage growing on the law office's profile with no matching rise in **Your spend** is what customer payment looks like.

Timing affects this check. The page refreshes about once an hour, and a request can take a few hours to appear, so an early look may show nothing at all.